The resource name in Claude in Microsoft Foundry is the value that fills the `{resource}` placeholder in API endpoints. Note it when you provision the Foundry resource, the container for your security and billing configuration. Endpoints follow this format:

```
https://{resource}.services.ai.azure.com/anthropic/v1/*
```

The format does not depend on how you authenticate. Requests that use an API key and requests that use a Microsoft Entra ID token both go to endpoints of this shape.